**Q: Someone at a meetup compared MCP to a USB-C port and everyone laughed knowingly. I didn't get it. What was the point?**

MCP is the Model Context Protocol, an open protocol that standardizes how applications provide context to large language models (LLMs). The comparison is about having one common connection: like a USB-C port for AI applications, MCP offers a unified way to connect AI models to different data sources and tools. With it, AI systems can maintain consistent context across interactions and reach external resources in a standardized manner. On the Claude API, a separate feature called the MCP connector, available in beta, lets you connect to MCP servers directly from the Messages API.